The **Lite** seat type on an Enterprise plan doesn't give a member access to Projects, the public beta Claude Code feature in which Claude runs related tasks as parallel threads from one conversation. Members need another seat type, such as **Standard** or **Chat**. A member's seat type is changed at **Organization settings > Members**, found at claude.ai/admin-settings/members.